**Q: I assumed the Zoom plugin's raw capture sample makes one subscription for the whole session and records everyone through it. Is that how it's built?**

It is built differently: the Raw Video Capture example starts and stops capture per user. Its `MyDelegate` class implements the Zoom Video SDK's `IZoomVideoSDKDelegate` and reacts in `onUserVideoStatusChanged`. For each user in the list, it reads the video status from that user's pipe. When `status.isOn` is true and the user is not already in the `m_captures` map, it starts capture. When the video is off, it stops capture.

```cpp
ZoomVideoSDKVideoStatus status = user->GetVideoPipe()->getVideoStatus();

if (status.isOn) {
    if (m_captures.find(user) == m_captures.end()) {
        StartCapture(user);
    }
} else {
    StopCapture(user);
}
```